**Three Tool Groups in Remote MCP Compared: Payroll, Time Off, and Career and Documents**

Remote's listing in the Claude marketplace says that the company operates global employment, and it spells this out as contracts, payroll, compliance, legal entities, org structure, and time off. Remote MCP, the company's connector for AI tools, has tools whose names map directly to two of those areas, payroll and time off. A third group, for career development and documents, makes a useful contrast.

| Group | Number of tools | Tool names |
|---|---|---|
| Payroll | 4 | `get_payroll_calendar`, `list_employee_payslip_files`, `get_payslip_breakdown`, `list_employee_payroll_outputs` |
| Time off and calendars | 7 | `get_employee_time_balance`, `get_timeoff_leave_policies_summary`, `list_employee_timeoffs`, `get_employee_timeoff`, `list_paid_timeoff_days`, `list_employee_holidays`, `get_work_calendar` |
| Career and documents | 3 | `list_employee_career_goals`, `list_career_feedback`, `list_employee_documents` |

Time off is the largest of the three groups. Its names refer to balances, leave policies, time off records, paid days off, holidays, and the work calendar. It includes both a plural name, `list_employee_timeoffs`, and a singular one, `get_employee_timeoff`.

Payroll splits evenly, with two names that start with `get_` and two that start with `list_`. It has a calendar tool of its own, `get_payroll_calendar`, which is distinct from the `get_work_calendar` tool in the time off group.

Career and documents is the smallest of the three, and it is the only one in which every name starts with `list_`. Two of its tools concern careers (goals and feedback), and one concerns employee documents.